At the end of each harvest season, a fruit-packing cooperative retires the logins that its logistics agent used for seasonal haulers. So far the developer has only flagged them "retired" in the cooperative's own database, which Claude Managed Agents knows nothing about.

The Managed Agents API (beta) has an archive operation at both levels of its secret storage: for a vault, the container attached to sessions, and for a credential, one secret inside a vault. Each is a `POST` to the resource's path with `/archive` added:

```
POST /v1/vaults/{vault_id}/archive                               ArchiveVault
POST /v1/vaults/{vault_id}/credentials/{credential_id}/archive   ArchiveCredential
```

One departing hauler calls for ArchiveCredential on that hauler's login. A vault created just for the season calls for ArchiveVault. The Python and TypeScript SDK methods are `client.beta.vaults.archive` and `client.beta.vaults.credentials.archive`. Deleting is a separate operation that uses the `DELETE` method.